**Which AI is underneath?**

An IT manager is reviewing a request to adopt a new internal app platform. Before signing off, he asks which AI does the work when staff create tools and when automated agents run, and what information that AI operates on.

For Major, a platform for internal apps, workflows, and AI agents listed on the Claude Marketplace, the answer is Claude. The listing states that Claude powers two parts of the product. The first is Major's builder, which people use to create their tools. The second is Major's agents.

As for what it works with, the listing names three things: the company's data, its documents, and the systems the company already uses. The manager can record in his review that both the building side and the agent side of Major run on Claude.